**Metadata, token and registration endpoints: Claude's side of sign-in**

The metadata, the token endpoint and any dynamic client registration endpoint are the OAuth URLs that Claude itself calls when a Claude Enterprise member signs in to an MCP server behind an MCP tunnel. Each must be public or on a tunnel hostname, an address that accepts connections only from Claude. By default, Claude learns the URLs from two documents. One is the authorization server's metadata, usually at `/.well-known/oauth-authorization-server` or `/.well-known/openid-configuration`. The other is the MCP server's `/.well-known/oauth-protected-resource`.